**I set `bypassPermissions` as my starting mode in VS Code, but I'm still getting permission prompts and the option isn't even in the picker. Why?**

The Claude Code VS Code extension gates Bypass permissions behind a toggle. Open the extension settings and enable **Allow dangerously skip permissions**. While it's off, the mode indicator leaves Bypass permissions out, and a `bypassPermissions` value from either `claudeCode.initialPermissionMode` or `permissions.defaultMode` makes the conversation start in Manual, where Claude asks before most edits, shell commands, and network actions.

Auto has a similar fallback: whichever input selects it, the conversation starts in Manual if auto mode isn't available. Bypass permissions runs everything without asking, with a few exceptions, and is meant for isolated containers and VMs only.